**Short version please: how do we get Sealed Safety Data into our own cloud account?**

Set up customer-owned storage. That is the part of Enterprise Frontier Safeguards (EFS, in beta) that keeps Sealed Safety Data in storage you own: a bucket in your cloud account that receives prompts, responses and model reasoning, encrypted in Anthropic's format.

The bucket is mandatory for EFS. A workspace on Anthropic-managed storage isn't on EFS, since Anthropic stores encrypted copies of its prompts and responses. Owning the bucket doesn't make the contents readable, as your team can't read Sealed Safety Data there. Anthropic doesn't charge for EFS, but your cloud provider bills you for storage, including reads, writes and data egress. EFS is not HIPAA-eligible, so don't send protected health information to an EFS workspace.